Changing the role that a member holds in an organization is done in Anthropic's organization API by sending a POST request to `/v1/organizations/users/{user_id}`. The `{user_id}` placeholder is replaced by the ID of the member whose organization role should change. Among the four Users endpoints, the one that handles this role change is Update User.